**Listing my Claude files in Ruby: do I have to write my own pagination loop?**

You don't. In the Anthropic Ruby SDK, `client.files.list` supports `auto_paging_each`, which iterates through the listed files across pages for you. Pagination means that a long list arrives in several pages, and this helper saves you from handling each page by hand:

```ruby
client.files.list.auto_paging_each do |file|
  puts file.id
end
```

The block above prints the ID of each file as the iteration reaches it. `list` is one of the Claude Files API methods on `client.files`, alongside `upload`, `download`, `retrieve_metadata` and `delete`. The API is out of beta, so no beta header is involved, and SDK 1.64.0 or later is required.